**Unrecognized Link purchases**

Link, Stripe's digital wallet, lets Claude Duet pay for approved purchases in a research preview for Pro and Max plans in the US. A user who doesn't recognize a purchase should take three actions: deny any pending approval requests, disconnect Link from Claude Duet, and contact Link Support promptly. Link Support is at https://support.link.com/topics/link-agent-wallet.